Gardeners who upgrade during a chat unlock a seasonal growth preview in a garden design app, and lose it again when their trial credits run out. A preview takes minutes. The developer worries about two things: whether a tool introduced midway can run in the background, and what happens to a preview still in progress when access ends.

On the Claude Messages API, mid-conversation tool changes work with async tools. A custom tool that a `tool_addition` block defines can have async calls: the app answers with `status: "running"` and sends a second `tool_result` for the call when the preview is done. If a `tool_removal` block withdraws the tool in the meantime, that call still accepts late results.

The wait tool must remain available after the last message in requests with a running or late result, or the request returns a 400 error.